A config validator for a hiking-trail app should reject a bad model ID before anyone puts an agent on a nightly timetable. The developer needs an allowlist.

Scheduled deployments in Claude Managed Agents (beta) start agent sessions on a cron schedule and support 20 models. Six belong to the 4.x generation:

- `claude-haiku-4-5-20251001`
- `claude-opus-4-5-20251101`, `claude-opus-4-6`, `claude-opus-4-7`, `claude-opus-4-8`
- `claude-sonnet-4-6`

The other fourteen are:

- `claude-fable-5`, `claude-fable-5-1`, `claude-fable-5-2`
- `claude-mythos-preview`, `claude-mythos-5`, `claude-mythos-5-1`, `claude-mythos-5-2`
- `claude-opus-5`, `claude-opus-5-5`, `claude-opus-5-6`
- `claude-sonnet-5`, `claude-sonnet-5-5`, `claude-sonnet-5-6`
- `claude-haiku-5-5`

Only two IDs carry a date suffix, `claude-haiku-4-5-20251001` and `claude-opus-4-5-20251101`, so the validator should compare full strings instead of guessing a pattern. A trail-report agent on `claude-sonnet-4-6` passes the check, and so does one on `claude-haiku-5-5`.